To debug a flaky launcher, a developer of a podcast-transcript editor prints every claimed job to the log in full. She also copies the host's whole environment into each container, because that is quicker than listing names.

Both habits are unsafe with self-hosted sandboxes on Claude Managed Agents (beta). The commands that an agent runs can read the environment variables of the worker, the process that serves the session inside the sandbox. Whatever she passes in is visible to the agent, so the list of variables should stay short.

A claimed work item can include a `secret` that Anthropic issues for one session, delivered to the sandbox as `ANTHROPIC_WORK_SECRET`. That value goes only into the sandbox serving that session, and it is never logged. Her debug line should print something like the session ID and leave out the item's `secret` field.